Owen, a QA engineer at an online shop, needs a realistic test fixture for the moment a customer's question shows up in an agent's live feed. His invented JSON does not match what the app really receives.

The feed is Stream Session Thread Events (`GET /v1/sessions/{session_id}/threads/{thread_id}/stream`), a beta Managed Agents endpoint of the Claude API. An example `user.message` event from it looks like this:

```json
{
  "id": "sevt_011CZkZGPp1iBcp4kaQSihUm",
  "content": [
    {
      "text": "Where is my order #1234?",
      "type": "text"
    }
  ],
  "type": "user.message",
  "processed_at": "2026-03-15T10:00:00Z"
}
```

The `id` here starts with `sevt_`. `content` is an array of blocks, in this case one block with `type` set to `text`, so the customer's words are not a plain string at the top level. The outer `type` names the event, and `processed_at` is a timestamp. Owen uses this shape for user messages only, since the stream has 44 event types.